**I handle our books and I think Anthropic has been emailing our Claude Team receipts to me, but my inbox is a mess. What should I search for?**

Search for the subject line "Your receipt from Anthropic". Every Claude Team plan invoice is emailed automatically to the organization's billing email address, or to all of them if there are several, and that subject line will bring up previous invoice emails. Nobody has to request the emails. If your search comes up empty, check whether your address is actually one of the organization's billing email addresses, because those are the ones that receive the invoices.